To have Claude install Python and conda packages from your organization's own source while Claude Science runs code in the virtual machine on your computer, set up a package mirror. The minimum Claude desktop app version depends on the mirror. A name ending in `.lan`, `.internal`, `.local`, or `.home.arpa`, or one pointing to a private network address, calls for 19.28495 or later; otherwise 19.9903.1 or later is enough. In a HIPAA organization the virtual machine skips the mirror, and public sites such as PyPI supply packages when **Domain allowlist** is **Package managers only**.